With an hour before a client call, a partner at a small firm requests an estate review, knowing that one of the firm's platforms has been sluggish all week. He does not want one slow system to hold everything hostage, or to stare at a silent screen. The estate-and-tax-brief skill in Anthropic's Claude for Financial Advisors plugin tells Claude, once the household is confirmed, to pull from all connected sources in parallel, so that a slow or missing source degrades only its own section of the brief. Claude is to say first what it is about to gather and why, so that a slow pull doesn't look like a silent hang. It is also told not to ask "should I start?", because the skill's approval gates are the CRM writes in Step 8 and any format conversion at the end.